**The life of an agent in Claude Managed Agents, stage by stage**

An agent in Claude Managed Agents is a versioned object. The API reference in the launch-your-agent skill describes its stages as follows.

**Creation.** The agent is created once, with `POST /v1/agents` or `ant beta:agents create`. Only `name` and `model` are required; the other fields are `system`, `tools`, `mcp_servers`, `skills`, `multiagent`, `description` and `metadata`.

```bash
ant beta:agents create --name "..." --model '{id: claude-opus-5-5}' \
  --system "..." --tool '{type: agent_toolset_20260401}'
```

**Recording.** The response carries an `id` and a `version`, which begins at 1, and both should be kept. The skill has Claude append ids to a file called `IDS.env` immediately, as in `echo "AGENT_ID=..." >> IDS.env`, and load it with `set -a; source IDS.env; set +a` so that child processes inherit the values. Because every launch step consults that file first and skips whatever already exists, a step that failed can be repeated without producing duplicates.

**Updating.** A request to `/v1/agents/$AGENT_ID`, or the command below, produces a new version. Fields left out keep their values, but any array that is sent replaces the old array in full.

```bash
ant beta:agents update --agent-id "$AGENT_ID" --version "$AGENT_VERSION" --system "..."
```

Supplying `version` is optional. Sending the current number works as a concurrency guard and returns 409 on a mismatch, while leaving it out means the last write wins. Afterward, `AGENT_VERSION` in `IDS.env` is bumped to the returned version.

**Reviewing.** `GET /v1/agents/$AGENT_ID/versions` lists the agent's versions.

**Archiving.** `POST /v1/agents/$AGENT_ID/archive` archives the agent.